Picture a Messages API request to Claude Sonnet 5.6 on Bedrock that should run at `medium` effort, meaning a chosen level of token spending set through `output_config.effort`. The Amazon Bedrock Messages API list does not include that model. The same holds for Claude Sonnet 4.6, Claude Opus 5.6, 4.6 and 4.5, Claude Fable 5.2 and Claude Mythos 5.2. For all seven, Messages API effort is listed under Amazon Bedrock (bedrock-runtime).